**Q: I registered an OpenTelemetry destination with the Claude API last week, and I'd like to look at just that one. I want to know how it's set up, whether it's switched on, and how recent deliveries went. Is there a single call for that?**

There is. Retrieve the telemetry destination by its identifier:

```
GET /v1/organizations/telemetry_destinations/{destination_id}
```

Replace `{destination_id}` with the destination you want. This Claude API call reads three things about that one destination: its configuration, its state (whether it is enabled or disabled), and its most recent delivery results. All three of your questions are answered by the same request.